Curious about what instructions sit behind the chat window, a developer of a language-flashcard app tries coaxing Claude Haiku 5.5 on claude.ai into reciting them. She wants a real example to study before writing standing instructions for her own vocabulary helper.

The coaxing is unnecessary, since Anthropic publishes the text. A system prompt is the set of instructions a model is given ahead of the conversation, and the one for Claude Haiku 5.5 appears in the release notes at https://platform.claude.com/docs/en/release-notes/system-prompts/claude-haiku-5-5.

Its scope is specific: this is the system prompt that Claude Haiku 5.5 uses on claude.ai and in the Claude apps. The flashcard developer can read it to understand the setup behind those products. For advice on her own prompts to `claude-haiku-5-5`, the guide "Prompting Claude Haiku 5.5" describes patterns particular to that model.